Suppose an agent on a self-hosted Claude Managed Agents server calls `bash` and no worker, the component that runs such tools, picks up the call. After roughly 3 minutes the session pauses, which is unusual for a worker-run tool. Your code has nothing to reply to: it should stay connected to the stream, and the turn continues when a worker executes the call and returns its result. The pause is reported with the stop reason `requires_action`.